A sales manager asks Claude to rework a big slide in PowerPoint. While it runs, he clicks on another slide and nothing happens for a while. He suspects that his mouse or laptop has frozen.

What he sees is how Claude for M365 works with a busy Office app. Office runs one step at a time. Claude sends a step, such as a big slide edit, a large read, or a recalculation, and then waits for Office to finish it. As long as Office is busy with that step, other actions can stall as well.

The right response is to let each step finish. He should not click, type, or edit while Claude for M365 works, and he can ask for large changes as several smaller requests.